**Q: I'm new to this. The document block I'm sending to Claude has a "title" field. Is that just a label for my own bookkeeping, or does it do something?**

It does something visible. The `title` field names the document, and that name appears in the citations Claude returns when citations are enabled on that document. Citations are Claude's references to the places in your documents where it found information. If your block contains `"title": "earth.pdf"` together with `"citations": { "enabled": True }`, each citation pointing to that document carries the title you assigned in its `document_title` field. So if your interface displays citation details to users, the string you chose for `title` is the document name they'll see next to the cited passage.